**Q: I'd like to compare drafts. Am I right that `siege` keeps a copy of the old `proof.md` before each refine pass overwrites it?**

You are right. In every refine step of the math-proof plugin's `siege` skill, the judge sub-agent saves the incoming draft before rewriting `DIR/proof.md` in full, where DIR is the run directory. The copy's path follows this pattern:

```
DIR/judge/{S}_previous_proof.md
```

Here `{S}` is the step name, which runs refine_2, refine_3 and onward in order, so the draft that entered refine_2 is saved as `DIR/judge/refine_2_previous_proof.md`. In the same step the judge rewrites its running notes in `DIR/notes.md` and replies in under 150 words.